**Tracing a request or a resource back to its identity provider**

Reading the log of a self-hosted Claude Managed Agents server, you can tell which provider authenticated a token request: next to `auth=oidc` and the caller's subject (`sub=`), the line carries the issuer's label. That label also forms part of the creator that the server records for every resource. It comes from the `name` field of the issuer entry under `auth.issuers`, such as `okta`, and it should stay the same once resources exist.